The customer-escalation skill in Anthropic's customer-support plugin (anthropics/knowledge-work-plugins repository) warns: "Don't escalate and forget. Maintain ownership of the customer relationship." After escalating, support checks with the receiving team for progress, updates the customer even if there is no new information, adjusts severity if the situation gets better or worse, and documents all updates in the ticket for an audit trail. When the issue is resolved, support closes the loop by confirming with the customer, updating internal tracking and capturing learnings.